# Planning conversation: rolling out live tool previews across clouds

Two engineers discuss adopting fine-grained tool streaming, the Claude API feature that streams a tool's input as it is generated, without buffering or JSON validation.

**Priya:** We deploy on Microsoft Foundry and Google Cloud. Is it beta on either?

**Tomás:** No. It is stable on Microsoft Foundry and on Claude Models on Google Cloud, Anthropic managed or Google managed. The same goes for the Claude API, Claude Platform on AWS and Amazon Bedrock, bedrock-runtime included.

**Priya:** Which models can we pick?

**Tomás:** For Haiku, `claude-haiku-5-5` and `claude-haiku-4-5-20251001`. For Sonnet, `claude-sonnet-5-6`, `claude-sonnet-5-5`, `claude-sonnet-5` and `claude-sonnet-4-6`. Opus has `claude-opus-5-6`, `claude-opus-5-5`, `claude-opus-5`, `claude-opus-4-8`, `claude-opus-4-7`, `claude-opus-4-6` and `claude-opus-4-5-20251101`. Then come `claude-fable-5-2`, `claude-fable-5-1`, `claude-fable-5`, `claude-mythos-5-2`, `claude-mythos-5-1`, `claude-mythos-5` and `claude-mythos-preview`.

**Priya:** One agent has a computer use toolset entry. Can it send the `fine-grained-tool-streaming-2025-05-14` beta header?

**Tomás:** It can't. The API rejects a request that has that header together with a computer use or browser use toolset entry. Leave the header off and set `eager_input_streaming` to `true` on the user-defined tools that need it.

**Priya:** What new failures should we expect?

**Tomás:** Bad JSON. The server doesn't validate before sending, so input can be partial or invalid, and a response that ends with stop reason `max_tokens` can leave a parameter half written. We accumulate the fragments, wrap the parse in error handling, and add a path for input we can't parse, which we can return to Claude.